Seven tools containing `DataDump` sit in one Claude marketplace tool list for event data: `get_boothDataDump`, `get_scheduleDataDump`, `get_interestDataDump`, `get_exhibitorInterestDataDump`, `get_entityDataDump_session`, `get_entityDataDump_exhibitor`, and `get_entityDataDump_attendee`. Five further `get_` tools have neither that word nor a `_load` ending: `get_rooms`, `get_meetingProgram`, `get_attribute_search`, and two similarly spelled entries listed separately, `get_sessionAttendance` and `get_session_attendance`. All twelve are tools of the RainFocus connector for Claude.